Jonas, a mobile developer, merged his pull request on Friday, and the branch was deleted. On Monday his cloud session fails with `couldn't be found in the remote repository`, and retrying gives the same result.

His company uses Claude Code self-hosted environments, in public beta on Team and Enterprise plans, which run cloud sessions on runners inside its network. For that message, or for `couldn't find remote ref`, he should search the git host for exactly the branch name in the message. If the branch was never pushed, he pushes it. If it was deleted after a merge, as here, he restores it from its pull request. Retrying fails the same way until that's done. Afterward he sends the session a new message, or starts a new session from a branch that has been pushed. Before v2.1.314, the message said the branch `no longer exists on the remote`; the same checks apply.